**Reviewing a PR that trims our `voyage-code-4` vectors from 1024 to 256 dimensions in NumPy. What should the renormalizing step look like, and can it blow up?**

It can, if a row has a norm of zero, so the code should check for that before dividing. Voyage AI's `voyage-code-4` produces Matryoshka embeddings, which you shorten by keeping the leading dimensions and normalizing again. In Python:

```python
import numpy as np
import voyageai

vo = voyageai.Client()
embd = vo.embed(
    ["Sample text 1", "Sample text 2"], model="voyage-code-4", input_type="document"
).embeddings

v = np.array(embd)[:, :256]
row_norms = np.linalg.norm(v, axis=1, keepdims=True)
if np.any(row_norms == 0):
    raise ValueError("Cannot normalize rows with a norm of zero.")
resized_embd = (v / row_norms).tolist()
```

The slice takes the first 256 columns, `np.linalg.norm` computes each row's Euclidean norm, and the `ValueError` prevents division by zero.